**Listing only skills shared with the whole organization**

*How do I restrict skill usage results to org-shared skills, and why do some rows have no sharing value at all?*

Add a filter of the form `filter[]=share_status:{value}` to Get Skill Usage (`GET /v1/organizations/analytics/skills`):

```
filter[]=share_status:organization
```

The `share_status` field takes one of three values, `private`, `organization` or `public`, and it applies to claude.ai only. Rows show null for skills used only in Claude Code or Office, because those products have no per-skill share-status concept. The field is also null when share-status reporting is not yet available for your organization. Calling the endpoint takes a Claude Enterprise plan and an API key with the `read:analytics` scope.